**The life of a cache diagnostics fingerprint, in four stages**

Claude's cache diagnostics feature finds the point where two Messages API requests diverge, which helps explain a prompt cache miss. It works from a small stored record called a fingerprint.

*Stage 1: creation.* The API writes a fingerprint only when a request carries the `diagnostics` object. A request that leaves the object out produces no fingerprint.

*Stage 2: storage.* The record is filed under the `id` of the response and scoped to your organization and workspace. It contains cryptographic hashes and token-count estimates, and nothing more. Anthropic keeps no raw prompt text and no raw Claude output for this feature, and it puts the fingerprint to no other use.

*Stage 3: lookup.* A later request names the stored record by sending that `id` as `diagnostics.previous_message_id`. The lookup succeeds only within the same organization and workspace, and a request from elsewhere gets `previous_message_not_found`. To confirm that two calls share a workspace on the Claude API, compare the `anthropic-workspace-id` header on their responses. On Claude Models on Google Cloud (Anthropic managed), compare the workspace ID that appears in each request URL.

*Stage 4: expiry.* Fingerprints lapse after a short period, so compare requests that were sent near each other in time.

This brief retention is also visible in the feature's data-handling status. `/v1/messages` with `diagnostics` is eligible for zero data retention (ZDR) on a qualified basis: the fingerprint is held briefly to permit the next comparison, and restrictions apply to Covered Models. The feature is not HIPAA eligible.